Delivery Hero, which operates in about 65 countries and connects customers with restaurants, grocery stores and shops through local brands, stated a goal of deploying Claude to approximately 50% of its engineers. The company has over 4,000 engineers. The Claude customer story on Delivery Hero gives this figure as a goal in its plans for the future, and it does not describe a rollout already completed.